**Teammates can edit our `AGENTS.md`, so I've been told it belongs in a `tool_result`. How do I build those messages by hand?**

Declare a file-reading tool on the first Claude API request, or add it later in a system message, and have your code answer Claude's calls to it. After the next user message, append the call and, directly after it, the result:

```json
[
  { "role": "user", "content": "Run the tests again." },
  {
    "role": "assistant",
    "content": [
      {
        "type": "tool_use",
        "id": "toolu_app_agents_md_1",
        "name": "read_file",
        "input": { "path": "AGENTS.md" }
      }
    ]
  },
  {
    "role": "user",
    "content": [
      {
        "type": "tool_result",
        "tool_use_id": "toolu_app_agents_md_1",
        "content": "The file's text"
      }
    ]
  }
]
```

The `tool_use_id` repeats the call's `id`, and Claude answers after the result. On models with preserved thinking, such as Claude Opus 5.6, this only appends, so earlier messages stay unchanged.